**Three differences mean three places to look in the code**

Between two Claude API requests, the system prompt shifted, the first user message was altered and a later text block vanished. On a preserved-thinking model such as Claude Fable 5.2, these are three distinct edits, each traceable to its own spot in the request-building code. They surface as `system[0] changed at char 78`, `messages[0] (user) content[0] (text) changed` and `messages[2] (user) content[1] (text) removed`. The script that produces this output, when run on the request pair where a conversation first broke, is `prefix_diff.py`.